Dele, a freelance marketing consultant, wants more than a posting button. Clients ask him for monthly plans, launch sequences, fresh angles and an honest review of their accounts. The Antwork plugin for Claude, according to its marketplace listing, adds skills for eight kinds of work: content calendars, repurposing one piece across platforms, campaigns, post ideas, variations on what went viral, brand voice, analytics and audits. It also adds 5 audit agents. Dele's requests line up with that list. A monthly plan falls under content calendars, a launch sequence under campaigns, fresh angles under post ideas, and an account review under audits. These come on top of Antwork's planning, drafting, scheduling and publishing across 14 networks from chat.